**An audio guide stuck at gallery six**

A museum uses an agent on Claude Managed Agents to write narration for each exhibit. Halfway through, the session hits its spending cap and goes idle with `stop_reason: budget_reached`. The developer searches the list of sendable events for something like "resume" and finds nothing.

No such event exists, and none of the events sent to `POST /v1/sessions/{id}/events` restarts a session paused at its cap. The fix is an update to the session's budget, in one of two forms. The developer can set the budget above the list cost consumed so far, which the `session.usage` event reports as `list_cost`. Budget amounts are in cents, so "500" is $5. Or the developer can drop the cap entirely:

```json
"budget": null
```

Once the platform accepts the update, the paused narration work picks up automatically, with no follow-up message required.